**An unlisted skill is still reachable in a Claude Agent SDK session**

Leaving a skill out of the allowed set in a Claude Agent SDK session doesn't cut off every route to it. Read and Bash can open its files, since nothing is removed from disk. A prompt of the form `/<name>` still dispatches it if it is user-invocable, and subagents fall outside the restriction. The two effects you do get are that the model no longer sees the skill and that the Skill tool refuses it. The option that applies this partial restriction is the `skills` list.